A technical writer who scripts his own tooling has Claude revise Markdown manuals. His code routes tool calls by name and waits for `text_editor`, but that branch never runs.

He is using the text editor tool of version `text_editor_20241022` in the Claude API's beta Messages endpoint (POST `/v1/messages`), and its name differs from its type. The definition reads:

```json
{"type": "text_editor_20241022", "name": "str_replace_editor"}
```

`text_editor_20241022` is the value of `type`, while `str_replace_editor` is the fixed value of `name`. The model calls the tool as `str_replace_editor`, and `tool_use` blocks carry that same name. The fix is to define the tool with both values exactly as shown and to change the routing check from `text_editor` to `str_replace_editor`. This pairing is the one for version `text_editor_20241022`.